**Q: Someone told me the Zoom API's operation for putting a device in a group is really spelled `assginGroup`, letters swapped and all. True? And what else can I do with devices?**

True. The Zoom Meetings API inventory in the partner-built Zoom plugin (anthropics/knowledge-work-plugins) lists `PATCH /devices/{deviceId}/assign_group`, which assigns a device to a group, with the operation ID spelled `assginGroup`. The path itself spells `assign_group` normally. Elsewhere in the Devices tag, `GET /devices` lists devices, `POST /devices` adds one, and `GET /devices/groups` gets ZDM group info. On `/devices/{deviceId}`, GET returns device detail, PATCH changes the device and DELETE deletes it. `PATCH /devices/{deviceId}/assignment` changes device association.